**Q: My provisioning script for Claude Tag Bundles can rerun after a partial failure. I assume attaching the same Bundle to the same Slack channel twice creates a duplicate, so I need to check first?**

That check isn't needed to avoid duplicates. If you call the Attach Bundle endpoint of the beta Claude Tag API (`POST /v1/organizations/claude_tag/bundles/{bundle_id}/targets`) for a Slack channel or workspace that the Bundle is already attached to, it returns the existing Bundle Target. A Bundle Target is the object that represents one Bundle attached to one channel or one workspace, so the rerun hands your script the attachment that's already there. This holds for both target types, `slack_channel` and `slack_workspace`.